**What gets sent if I hand the SDK a plain reader for an upload?**

*Experienced Go dev here. I'd like the exact rules for the multipart part's name and type.*

In the Anthropic Go SDK, file upload parameters in multipart requests have the type `io.Reader`, and the reader's contents go out as a multipart form part. The part's metadata depends on which methods your reader has:

- **Content type:** `application/octet-stream`, unless the reader has a `ContentType()` method.
- **File name:** empty, unless the reader has a `Filename()` or `Name()` method.

A file returned by `os.Open()` has `Name()`, and the SDK sends only the part of its path after the last `/`. Opening `/srv/exports/orders.json` therefore uploads the name `orders.json`. To set both values yourself, wrap the reader with `anthropic.File()`.